Deepgram is described in its README in the Claude Cookbooks (anthropics/claude-cookbooks, third_party/Deepgram) as "a foundational AI company". The README credits it with four kinds of capability: speech-to-text, text-to-speech, text-to-text and language intelligence. Their stated purpose is to make data readable and actionable, whether the consumer of that data is a human or a machine.